**Another team owns our Idira tenant settings. Anything I can do from the Claude side about `jwt_lifetime_too_long`?**

Yes. This Workload Identity Federation failure has one fix on each side. In the Claude Console, you can raise the federation issuer's maximum lifetime. In Idira Secure Workload Access (SWA), the owning team can lower the trust domain's `jwt.token_ttl`. Either change is a valid route.

The value being judged is the lifetime of the JWT-SVID, the short-lived token that SWA issues and your workload exchanges for a Claude API access token. Compute it as `exp` minus `iat` from the decoded claims. Anthropic expects `3600` seconds or less unless the issuer's maximum has been raised, and by default it rejects JWT-SVIDs that last longer.